**Worked example: a Claude Tag disconnect in Slack, three ways it can end**

Priya asks `@Claude` in a Slack thread to fix a failing import. Midway, Claude Tag posts a message that starts "I lost my connection". (The other opening is "I got disconnected partway through and may not have finished".) The sandbox, the machine running this thread's session, has stopped during the turn, and the step in progress may be incomplete. The message says Claude is recovering and names a wait, so Priya waits.

*Ending one: the message disappears.* The same machine came back, and Claude removed the disconnect message from the thread. Priya has nothing to do.

*Ending two: the message changes.* Claude restarted on another machine and edited the text to:

> I've restarted on a fresh machine. Uncommitted changes from before the restart may not have carried over, so I'll re-check my work before continuing. No need to mention me.

Priya waits for Claude's next post in the thread. Claude re-checks what it did earlier and then carries on.

*Ending three: the wait passes with no post.* Priya mentions `@Claude` in the same thread, which is also what she would do if the message had asked for a mention. Claude runs the interrupted step again. She then goes through the files and drafts from before the disconnect and asks Claude to redo whatever is missing.

Suppose that her mention in the third case produces another disconnect message. The problem hasn't cleared yet, so she lets a few minutes pass and mentions Claude in the thread once more.